A user who asks "what if" about a previous answer wants Claude to build on the work it already did. In Python on the Claude Messages API, that work travels in thinking blocks, which sit beside the answer text in the first response. The example below, using Claude Opus 5.6, extends the same list with the full response and the new question, sends it again and prints only the text blocks. The piece that carries the reasoning over is `first.content`, passed whole.

```python
import anthropic

client = anthropic.Anthropic()

messages = [
    {
        "role": "user",
        "content": "A recipe for 4 people needs 300 g of rice. "
        "How much do I need for 7 people?",
    }
]

first = client.messages.create(
    model="claude-opus-5-6",
    max_tokens=16000,
    thinking={"type": "adaptive"},
    messages=messages,
)

messages.append({"role": "assistant", "content": first.content})
messages.append({"role": "user", "content": "What if 9 people come?"})

second = client.messages.create(
    model="claude-opus-5-6",
    max_tokens=16000,
    thinking={"type": "adaptive"},
    messages=messages,
)

for block in second.content:
    if block.type == "text":
        print(block.text)
```